**Seeing a usage-tier spend cap and setting speed from Go**

A Console organization's usage-tier spend cap began to appear as a read-only spend limit in anthropic-sdk-go on 2026-10-15. On that date, Messages also received two speed-related additions, namely a parameter named `speed` and a usage field, `usage.speed`. Go developers looking for either change need the release that delivered them, which was Anthropic Go SDK version 1.82.0.